**Q: Does the Slack hook example in plugin-dev just post a message and let the tool call go through?**

No, it blocks the call. The Slack notification example in the advanced reference of the hook-development skill (plugin-dev plugin, `anthropics/claude-plugins-official`) reads the hook input, pulls out `.tool_name` with `jq -r`, and posts a JSON `text` message to the webhook URL held in `$SLACK_WEBHOOK`. The message says the hook blocked that tool's operation. After posting, the script writes `{"decision": "deny"}` to stderr and exits with code 2.

```bash
#!/bin/bash
input=$(cat)
tool_name=$(echo "$input" | jq -r '.tool_name')
decision="blocked"

# Send notification to Slack
curl -X POST "$SLACK_WEBHOOK" \
  -H 'Content-Type: application/json' \
  -d "{\"text\": \"Hook ${decision} ${tool_name} operation\"}" \
  2>/dev/null

echo '{"decision": "deny"}' >&2
exit 2
```